Before Claude can query a Realize campaign or pull a report through the Realize Plugin, it needs an `account_id`, because all the other Realize MCP tools depend on that identifier. Finding the user's Realize accounts and capturing this ID is the job of the plugin's component named accounts, and it has to come first, ahead of any campaign or report request.